**Our script lists MCP tunnel certificates through the Admin API, and I just saw that the endpoint is marked deprecated. Does that mean it's already broken?**

Deprecated does not mean broken yet. An existing integration that calls the beta endpoint List Tunnel Certificates, `GET /v1/organizations/tunnels/{tunnel_id}/certificates`, continues to work with the `anthropic-beta: mcp-tunnels-2026-05-19` header and the `org:manage_tunnels` scope.

That holds only during the migration window. After the window, the endpoint will be removed, so plan to move your script to its replacement, `/v1/tunnels` on the Claude API. The replacement uses a different header, `anthropic-beta: mcp-tunnels-2026-06-22`, and a WIF token carrying the `workspace:manage_tunnels` scope.